**Accuracy is low: fix the prompt or add reasoning?**

Kwame sorts maintenance reports for a property company with a script that calls the Claude API. Some tricky reports land in the wrong category, and his first instinct is to switch on deeper reasoning for every request and hope the errors vanish.

The option he has in mind is extended thinking, which gives Claude time to work through a problem before its final response. His prompt evaluations, the tests that measure how accurate a prompt's outputs are, should make the decision. The order is:

1. Run the prompts without thinking and check accuracy.
2. Optimize the prompt thoroughly.
3. Consider enabling extended thinking only if accuracy still doesn't meet requirements.

The sequence matters because thinking tokens are paid for and thinking adds latency. If a better prompt brings Kwame's results up to his requirements, he has no reason to take on those costs.